**Our company already buys Claude through a cloud vendor. If we self-host Claude Managed Agents, are we stuck calling Anthropic directly?**

No. The Claude API is only the default destination for model calls from a self-hosted Claude Managed Agents server. You can redirect those calls to any of four alternatives: Amazon Bedrock, Claude Models on Google Cloud (Google managed), Microsoft Foundry, or a model gateway that you operate yourself. The destination is called the inference provider.

Self-hosting requires access, which you request from your Anthropic account team. If you are a member of a Claude Console organization that has already been granted access, sign in to the Claude Console and switch to that organization.